# How Claude Code decides whether to copy a plugin

Claude Code reads a plugin's files either in place, from the location where you keep them, or from a copy in the plugin cache. The cache sits under the plugins root, which is `~/.claude/plugins` unless you set `CLAUDE_CODE_PLUGIN_CACHE_DIR`. The plugin's origin determines which of the two happens.

Three origins load in place.

The first covers plugins passed with `--plugin-dir` and skills-directory plugins, which live under `~/.claude/skills/` or `.claude/skills/`. On your machine, Claude Code loads their directory directly. Archives take one extra step: a `--plugin-url` archive or a `.zip` given to `--plugin-dir` is extracted into a session temp directory first.

The second is a plugin listed by a relative path in a marketplace that you added from a local path. It loads from its own path inside the marketplace folder. Edits to that source directory take effect at the next session start or `/reload-plugins`, and no version bump is needed. The plugin's hook processes and its MCP and LSP servers receive a `CLAUDE_PLUGIN_ROOT` that points at the source directory.

The third is a `command`-source plugin in link mode. Its command prints a directory, and that directory loads in place through links in the plugin's cache entry.

Every other marketplace plugin is copied. At install, Claude Code writes it to this location under the plugins root and loads it from there:

```text
cache/<marketplace>/<plugin>/<version>/
```

The copy includes only the plugin directory. When a script inside a copied plugin reads a path above the plugin root, such as `../shared`, it finds nothing, because those outside files were never copied.